**Q: Reviewing a pull request that swaps Claude Sonnet 4.6 for Claude Sonnet 5.6 and touches nothing else. Any default that shifts silently?**

Check the effort parameter, which steers how much the model thinks under adaptive thinking. On the Claude API its default is `high` for Claude Sonnet 4.6 and `medium` for Claude Sonnet 5.6. Requests that never specify effort will therefore drop from `high` to `medium` once the swap is merged. If the team wants to stay at `high`, the pull request should set effort explicitly.

The same check applies to other destinations. Claude Opus 5.6 and Claude Haiku 5.5 default to `medium` too, while Claude Fable 5.2 defaults to `high`, the same as Sonnet 4.6.